**Why the schema is sent again after the tool has run**

Once a tool has been executed, the conversation history refers to it: there is a tool use block in which Claude requested the call and a tool result block with the output. Claude relies on the tool's schema to make sense of those references. For that reason, the Claude API follow-up request cannot drop the schema, even if all that remains is a final answer with no further call. In Python the schema is repeated in the `tools` parameter.

```python
client.messages.create(model=model, max_tokens=1000, messages=messages, tools=[get_current_datetime_schema])
```